# Review: proposed alert and report rules for Claude for M365 spans

A teammate drafted four rules over `agent.query`, the root span that Claude for Excel, PowerPoint, Word, and Outlook send once per turn to a custom OpenTelemetry collector.

**Rule 1: "The connector list loaded when `mcp.fetch_http_status` is 200."** Please change this. The attribute holds the last response received while reading the user's Claude account connector list, and it can be 200 during an `error` or `timeout`, from an earlier page or an unreadable response. It is also absent for `not_attempted`, for `no_auth`, and when nothing came back. Test for `mcp.fetch_status` equal to `success`.

**Rule 2: "Alert on any `mcp.fetch_status` except `success`."** This is too broad. `error` means a request was refused or failed, `timeout` means a response took over 5 seconds, and `no_auth` means no Claude sign-in token existed to send. `not_attempted`, however, appears when loading had not finished by the end of the turn, and on third-party platform connections (Enterprise Admin Console–managed ones included), where Claude account connectors are not loaded.

**Rule 3: "Alert when `sandbox.function_freeze` is `off` or missing."** Remove it. The attribute, `on` or `off`, shows whether an extra protection for scripts Claude runs was active in the task pane. `off` needs no action, and the value is unset until the pane's first script has run.

**Rule 4: "Office files uploaded equals `file.upload.document_count`."** The count differs in both directions. It includes PDF, JSON, XML, and `text/*` files besides types containing `document`, `spreadsheet`, or `presentation`, and it excludes `application/msword` and `application/vnd.ms-excel`, which go to `file.upload.other_count`. Report it beside `file.upload.count`, `file.upload.image_count` (`image/*`), and `file.upload.total_bytes`.